**Q: Which MCP working groups exist?**

The Model Context Protocol (MCP) project has fifteen working groups, which are the groups that build concrete solutions and are led by Leads:

- MCP Apps
- Core Primitives
- File Uploads
- Filesystems
- Governance
- Infrastructure
- Inspector V2
- Interceptors
- Progressive Disclosure
- Registry
- SDK
- Server Card
- Skills Over MCP
- Tasks and Events
- Transports

Topics such as Security and Authorization are missing from this list because they are run as interest groups, a separate kind of group that identifies and discusses problems. You do not need to be a member of a working group to take part in its work.